An orchard's irrigation agent runs around the clock, while the grower watches the app only during working hours. The developer wants small watering changes decided by a rule, large ones put to the grower, and something sensible at 3 a.m.

Claude Managed Agents leaves that decision to client code. When a tool-use event has `evaluated_permission === 'ask'`, the client picks the `result` of a `user.tool_confirmation`. The developer writes an `approve()` function that asks a person or applies their own rule, and it should deny when the client is unattended. In TypeScript, with the three helpers belonging to the app:

```ts
async function approve(event) {
  if (!growerIsPresent()) return false // unattended: deny
  return isSmallChange(event) || (await askGrower(event))
}

await client.beta.sessions.events.send(session.id, {
  events: [{
    type: 'user.tool_confirmation',
    tool_use_id: event.id,
    result: (await approve(event)) ? 'allow' : 'deny',
  }],
})
```

An overnight refusal can carry a `deny_message` telling the agent why.